`final_message()` returns the finished message from a stream opened with `create_stream(params).accumulate()` in the Anthropic Rust SDK (beta). It can be awaited straight away, with no loop over events. That form suits requests with a large `max_tokens` value, which should be streamed because the SDK returns an error for them otherwise. In this example `question` is a user message built earlier.

```rust
let params = MessageCreateParams::builder()
    .model(Model::ClaudeOpus5_6)
    .max_tokens(64_000)
    .messages([question])
    .build();
let stream = client.messages().create_stream(params).accumulate().await?;
let message = stream.final_message().await?;
```